A contractor building a bike-shop inventory assistant has an AWS profile pointing at whichever region his last client used, and he wonders where his Claude storage will land. The Terraform file for Enterprise Frontier Safeguards (EFS) creates the S3 bucket and KMS key in the region that `AWS_REGION` sets, and two other values have to agree with it. If the `region` variable differs, the apply stops. If the bucket's region differs from the one entered in the Claude Console, **Test setup** fails. He should use the region in the Console's command; when it names no other, Anthropic recommends us-east-1.

Only standard AWS regions work. In GovCloud (US), China or another separate part of AWS, the apply stops with nothing created. The same happens when the bucket name is already taken, in his account or anyone else's.